Treating one user differently from another is the app's job when an iOS or macOS app authenticates to the Claude API by proving it is a genuine build. The credential the device receives identifies the app only, with nothing about the person holding the phone or Mac. Its reach is also narrow: it is tied to one workspace and can only send messages and count tokens. These limits apply to every App Attest access token.